An event that appears in both the listed history and the live stream of a Claude Managed Agents session (beta) has to be skipped the second time. Java's set semantics handle this: adding an id that is already present returns false. A reconnecting client therefore adds every past id while listing history, then treats a false result in the live loop as the signal to move on. One `HashSet<String>` does all of this work, under the name `seenEventIds`.

```java
// History loop, for each past event
seenEventIds.add(obj.orElseThrow().get("id").asStringOrThrow());

// Live loop, for each streamed event
if (!seenEventIds.add(obj.orElseThrow().get("id").asStringOrThrow())) continue;
```

In each loop, `obj` holds the result of `_json().orElseThrow().asObject()` for the current event.